**One user still has to click**

Most of the accounting team found the ledger connector already signed in on Monday. Dev did not, and he filed a ticket. Mei at the help desk needs to know whether he is locked out and why it happened.

He isn't locked out. Claude Desktop 20.10192.0 or later offers two no-click switches for a managed MCP server set to **Bring your own client**: **Auto-connect** and **Auto-connect with your identity provider**. With either one, a sign-in that doesn't work leaves the user to sign in with a click, as for any other server.

For the cause, Mei opens Claude Desktop's `main.log` on Dev's device and searches for these entries:

```text
auto-connect: not connected
auto-connect: left for Connect
```

Either entry records the reason under `why`.